The default effort level is the setting Claude starts with in Claude Chat and Cowork, and it is the recommended balance for everyday work. It weighs thoroughness against speed and usage, and it suits most tasks. Because no single balance fits all work, the effort controls let a user spend more on tasks judged worth it and less on the rest.